Waiting longer than necessary for work that Claude Fable 5 does complete is a reason to change a setting. So is wanting a quicker, more interactive way of working with the model. In both cases the adjustment is to reduce effort, the main control for the trade-off among intelligence, latency and cost. Performance holds up well at lower levels, where Claude Fable 5 often exceeds what prior models delivered at `xhigh`.